The return value of `client.messages.batches.create(...)` in the Anthropic Python SDK is a batch object, not a set of model answers. On the Claude API's Message Batches API, requests run asynchronously, and the object describes the submission. Its `id` identifies the batch in later calls to `retrieve` and `results`. Its `processing_status` reports the batch's current state.

```python
message_batch = client.messages.batches.create(requests=requests)

print(f"Batch ID: {message_batch.id}")
print(f"Status: {message_batch.processing_status}")
```

In this snippet, `client` is `anthropic.Anthropic()` and `requests` is a list of `Request` entries.